Autocomplete suggests `anthropic_workspace` when a developer at a property management firm starts describing the company's Slack workspace in Terraform. He accepts it, then wonders which of the IDs in his notes to fill in.

The suggestion is the wrong resource. `anthropic_workspace` manages a Claude Platform workspace and has nothing to do with Claude Tag. For Claude Tag (beta, Claude Enterprise organizations only), the Slack workspace resource is `anthropic_beta_claude_tag_slack_workspace`, and its `id` takes the Claude Tag ID that begins with `slws_`:

```hcl
resource "anthropic_beta_claude_tag_slack_workspace" "office" {
  id = "slws_..."
  settings = {
    enabled = true
  }
}
```

This minimal block would clear the omitted `instructions`, `model`, `environment_id` and `guest_policy`, so he declares any that he wants to keep.

Channels are identified differently. `anthropic_beta_claude_tag_slack_channel` takes Slack's own workspace and channel IDs in its `slack` argument.